Marcus copied an access token out of a chat message and pasted it into the configuration for a hosted MCP server, which gives Claude Code extra tools. The server keeps refusing him. He has compared the token with the original character by character, and it looks identical.

An invisible space at the start or end of the value is a likely culprit. Hidden leading or trailing whitespace is a common reason authentication fails after a token has been pasted, and Claude Code checks MCP config values for it. The warning appears in the output of this shell command:

```bash
claude mcp list
```

Whenever the failure detail on a `Failed to connect` status points to a credential or a URL, those warnings are worth reading too. If a value is flagged, Marcus removes the stray whitespace from it.